After an encryption key change, some Amazon S3 buckets need to be replaced and not re-registered. For customer-owned storage in Claude Platform's Enterprise Frontier Safeguards beta, the right move in those cases is to use Anthropic's setup file to create a new bucket. To tell whether this applies, look at what the IAM roles are called. The rule covers setups whose roles have fixed names, such as `anthropic-efs-ingest`.